A validation error can appear when a Claude API request pairs a `_20260209` web search or web fetch tool with a model that does not support programmatic tool calling. By default these tool versions accept calls only from code execution, and on those models they must be configured for direct calls by Claude. The error message itself names the fix, which is adding `"allowed_callers": ["direct"]` to the tool object.